**Q: I signed up for the Claude API on my own and want to try the cookbook notebook about managing an organization. Will my account work?**

An individual account won't, because the Admin API isn't available for individual accounts. The Admin API is the set of REST endpoints under `/v1/organizations` for managing users, workspaces, API keys and service accounts.

The Claude Cookbook's Admin API notebook (published August 26, 2026) needs a Claude Console organization, and belonging to one isn't enough. You must hold one of three roles in it: `admin`, `owner`, or `primary_owner`. Someone whose role is `user` or `developer` doesn't meet that prerequisite. The notebook also expects Python 3.11+ and `anthropic>=1.1.0`.